**We have a lot of engineers using Claude Code and I'm trying to work out what the Claude apps gateway would actually give us as an organization. What's the short list?**

Anthropic names four things that the Claude apps gateway provides for Claude Code. The first is corporate SSO (single sign-on) login, so developers authenticate through your company's identity provider. The second is centrally enforced policy, with settings defined in one place. Third comes role-based access, and fourth is per-user cost attribution, which ties spend to the individual developer who generated it. The gateway is self-hosted, so you run the control plane that delivers these features yourself. Anthropic introduced it for Amazon Bedrock and Google Cloud on June 29, 2026.